**A launch alias that blocks background runs**

Dev, a freelance web developer, launches Claude Code through a shell alias that lists the tools Claude may use by name. Whenever Claude's script kicks off a lengthy end-to-end test, Claude goes quiet until it ends, and Dev can't ask anything else.

The alias is what he should change. Dev is using Code Mode, an experimental Claude Code feature in which Claude writes JavaScript that makes tool calls. That code can run in the background for up to two hours while he keeps talking to Claude, but Claude can wait instead in a session where tool names were passed to `--tools`. Code that Claude waits for stops after ten minutes.

To get background code, Dev starts a new session in auto mode, with Code Mode on and without the `--tools` flag:

```bash
claude --permission-mode auto
```